Whether a result of Anthropic's usage analysis can be tied to an account depends on the purpose of the run. In research and aggregate product-usage work, information is anonymized, and employees get no access to raw conversations or customer-specific data. In safety work, results are linkable to individual accounts and are guarded by strict access controls. The first set of protections is described for Clio in its research and aggregate uses, and the second for the different, safety-focused version of Clio.